# How to Get `/ip-legal:takedown` Ready to Work

`/ip-legal:takedown` belongs to the ip-legal (IP Counsel) plugin in Anthropic's anthropics/claude-for-legal repository on GitHub. It drafts DMCA takedown notices, triages notices you have received and drafts §512(g) counter-notices. Several checks come before any drafting.

**1. Complete the plugin's setup.** The skill tells Claude to begin by loading your practice profile, the file in which the plugin's cold-start interview records how your practice works:

```
~/.claude/plugins/config/claude-for-legal/ip-legal/CLAUDE.md
```

If the file does not exist, or if it still holds `[PLACEHOLDER]` markers, Claude is to stop and send you to `/ip-legal:cold-start-interview`. The skill's reason is that it depends on your approval matrix and practice profile.

**2. Settle which matter applies.** Claude is next told to check the `## Matter workspaces` setting in the profile. A value of `✗` for `Enabled` means the step is skipped. If workspaces are enabled and no matter is active, Claude is to ask which matter the work is for. You can answer by running `/ip-legal:matter-workspace switch <slug>` or by saying `practice-level`.

**3. Invoke the skill.** Its argument hint is `<--send | --respond | --counter> [context or path to incoming notice]`, so a flag can stand alone or carry a path:

```
/ip-legal:takedown --send
/ip-legal:takedown --respond ~/Downloads/youtube-takedown-notice.pdf
/ip-legal:takedown --counter
```

**4. Expect a flag on non-US facts.** DMCA §512 is US federal law. Where the service provider, the content or the infringer sits outside US jurisdiction, the skill has Claude raise that before drafting. You may need an EU DSA (Digital Services Act) notice, a UK OSA (Online Safety Act) notice or a local-regime instrument, either in place of a DMCA notice or alongside one.